Addepar serves both data-gathering steps in the alts-brief skill of Anthropic's Claude for Financial Advisors plugin: Step 1, the alts book, and Step 2, the liquid book. While the question of which platform is the liquid book of record remains open, Addepar's first read carries Step 1's fields only. If the advisor names Addepar, its Step 2 fields go in a second read. If the advisor names another platform, Addepar still gets its Step 1 read, and its Sources entry gives that read's status and says its liquid book wasn't read.